A university's desktop support lead has a checklist from the infrastructure team: say which provider serves the model, what kind of credential is used, how long a sign-in lasts, which extra headers to send, and where artifact previews load from. He needs the setting name for each item.

Claude Desktop on 3P (third-party) has a managed-configuration key in the Connection category for each one:

- `inferenceProvider`, shown in the app as "Inference provider"
- `inferenceCredentialKind`, shown as "Credential kind"
- `inferenceSessionLifetimeSec`, shown as "Sign-in session lifetime"
- `inferenceCustomHeaders`, shown as "Custom inference headers"
- `userContentRendererUrl`, shown as "Artifact preview iframe origin"

All five also work with the Admin Console. Unless a label in a key's entry says otherwise, he can instead use an MDM (mobile device management) profile, the local configuration file or a bootstrap server.